Tomás keeps credentials for several services in files on his workstation. After he restricted where Claude's shell commands can write in Claude Code, he assumed those commands could no longer open the credential files either.

Reading and writing have different defaults under Bash sandboxing, the Claude Code feature that runs Claude's shell commands within limits set by the operating system. Writes are by default confined to the folder Claude Code started in and a temporary folder it creates. Reads are much broader: a sandboxed command can still read most of his files, including many credentials.

Tomás can close that gap by denying access to specific files, starting with the ones that hold his credentials. Built-in tools such as Read aren't limited by the sandbox, so his permission rules and permission mode decide what those tools can open.